**What does the raw token refresh request look like for Linked billing?**

*I have a customer's refresh token from Claude Platform Linked billing. What do I POST, and where?*

Linked billing, part of the Claude Platform OAuth beta, gives each linked customer an OAuth access token that bills only that customer. To renew it, POST JSON to `https://auth.claude.com/v1/oauth/token` with five fields. In Python:

```python
request = {
    "grant_type": "refresh_token",
    "refresh_token": refresh_token,
    "client_id": "clid_01ABcDeFgHiJkLmNoPqRsTuV",
    "client_assertion_type": "urn:ietf:params:oauth:client-assertion-type:jwt-bearer",
    "client_assertion": assertion_jwt,
}
```

Here `refresh_token` is the customer's stored refresh token, and `client_id` is your app's `clid_...` ID. The client assertion, `assertion_jwt`, is a JWT from your identity provider that authenticates your app to `auth.claude.com`. The `client_assertion_type` value is a fixed string that declares the assertion to be a JWT bearer.